**Why `.get` and not square brackets for click input**

Indexing a Python dictionary with square brackets raises an exception when the key is missing, which would turn a valid click request into a failure. A click without a position is legitimate: it means pressing the button wherever the cursor sits at that moment.

```python
def handle_left_click(tool_input):
    coordinate = tool_input.get("coordinate")
    if coordinate is None:
        return "clicked at current cursor"
    x, y = coordinate
    return f"clicked at ({x}, {y})"
```

The returned strings are placeholders for real mouse handling. The rule comes from `left_click`, a member of the `computer_toolset_20260801` computer use toolset on Claude Platform, whose `coordinate` input is optional.